**Judging a path by where it ends up**

What matters about `/memories/../../secrets.env` is its final location, which is outside the folder where Claude's memory files belong. A handler can test the final location directly: compute the canonical version of the requested path, then confirm that it remains inside the memory directory before running the operation. Python developers can build this test from `pathlib.Path.resolve()` and `relative_to()`, and other languages have their own built-in path security utilities. The technique is a defense against path traversal for the Claude API's memory tool.